**The `text` return value of `turn.complete` (Claude Code mods)**

A `text` field in the object returned from a `turn.complete` hook makes Claude Code show that line under Claude's answer. `turn.complete` is the event a mod handles when a turn, Claude's whole response to one prompt, has ended. This applies in the main conversation; a subagent's turn fires the event with `e.agentId` set, and the JavaScript hook below passes those on.

```javascript
on('turn.complete', async ($, e, next) => {
  if (e.agentId) return next(e)
  return { text: 'Done in 12 seconds' }
})
```